**Terminal or browser for a session with delegated agents?**

*My Claude Managed Agents setup has one agent handing work to several others. I assumed `--web` was the same view as the terminal, only prettier. Does the choice matter?*

For a multiagent session, it does. The terminal view of `ant beta:sessions connect` follows just the session's primary thread. That thread includes the messages exchanged between the agent that the session runs and the agents it delegates to, so you do see the handoffs. The browser viewer goes further and follows every thread. If you need more than the primary thread, add the flag to the `ant` CLI command:

```bash
ant beta:sessions connect sesn_011CZkZAtmR3yMPDzynEDxu7 --web
```